`disableBrowserExternalNavigation` is a Claude Desktop managed setting that blocks external sites in the Browser pane for users and for Claude. Localhost previews in the Code tab still load. In Cowork and chat, it turns off the built-in browser. HTML files opened in Desktop's SSH and WSL sessions stop running scripts as well; for the file pane, that part requires Claude Desktop v7.37095.0 or later. The value must be the JSON boolean `true`, since the string `"true"` is ignored.

```json
{ "disableBrowserExternalNavigation": true }
```